Before approving an automated onboarding flow, a ski resort's finance lead asks whether a burst of winter hires could quietly add paid seats to the company's Claude Enterprise plan. It can't. The Admin API's `POST /v1/organizations/invites` endpoint doesn't purchase seats.

On plans that draw members from a finite seat pool, each invite automatically takes a seat from the lowest tier that has availability. The request has no tier parameter, so the flow cannot ask for a particular tier for a particular hire. Once the pool is empty, the request fails with a 400 error.

The developer should have the flow pause on that error and notify whoever handles the plan. That person adds seats through the organization's plan management, and the flow then resends the same request. A 400 can also mean the address already has a pending invite or belongs to a member, so the flow should read the error first.